With `OTEL_LOGS_EXPORTER` set to `otlp`, a self-hosted Claude Managed Agents 0.20.0 server exports its server log to your OpenTelemetry collector. Lines in that log can identify people, which is worth knowing before you choose the value. The same setting had no effect on 0.18.0, because that release ignores the variable. When log export isn't something you want, unset `OTEL_LOGS_EXPORTER` as part of the upgrade.